The operations director of a medical group, who is Primary Owner of its Claude Enterprise organization, wants to try HIPAA for a week and switch it off if staff complain.

That trial isn't possible. Enabling HIPAA is a one-way decision: once it is enabled and the Business Associate Agreement (BAA) is accepted, the change can't be reversed from organization settings. It also resets certain settings across the organization, with some configurations returning to their defaults as part of the transition to a HIPAA-ready state. The onboarding modal and the Implementation Guide, which can be downloaded during the flow, detail what changes. The director must review both the BAA and the Implementation Guide before clicking "Accept and enable HIPAA."